**Returning text and JSON from one MCP tool call**

*Experienced Python dev here. I want a single Model Context Protocol tool result to carry readable text for the LLM and typed data for my application. What's the exact return statement?*

Build a `CallToolResult` with both parts. This is the pattern in the weather server tutorial for the Python MCP SDK, version 2.4.0 or higher:

```python
from mcp.types import CallToolResult, TextContent

return CallToolResult(
    content=[TextContent(type="text", text=text)],
    structured_content=alerts.model_dump(mode="json"),
)
```

The `content` argument is a list, here holding one `TextContent` item with the string the model reads. The `structured_content` argument holds the same data as JSON matching the tool's output schema. In this example `alerts` is an instance of a Pydantic model named `Alerts`, and `model_dump(mode="json")` produces the value to pass.